**Status pill in Claude for Manufacturing artifacts**

The status pill is a small rectangular stamp defined in the Claude for Manufacturing artifact style guide. It has a 2px radius and uppercase, weight-600 `--text-xs` text with `0.04em` letter spacing. Only semantic colors are allowed, never the accent. Each of its three variants uses the soft token as background and the strong token as text color.

```css
.status {
  display: inline-block;
  padding: 0.15rem 0.55rem;
  border-radius: 2px;
  font: 600 var(--text-xs) var(--font-body);
  text-transform: uppercase;
  letter-spacing: 0.04em;
}
.status--good { background: var(--good-soft); color: var(--good); }
.status--warn { background: var(--warn-soft); color: var(--warn); }
.status--critical { background: var(--critical-soft); color: var(--critical); }
```